**`client.beta.files` and `client.beta.skills` since Python SDK 1.2.0**

`client.beta.files` and `client.beta.skills` are the beta Files and Skills namespaces of the Anthropic Python SDK. In version 1.2.0 (2026-08-27) they stopped sending the `files-api-2025-04-14` and `skills-2025-10-02` headers. They began returning the same generally available (GA) shapes as `client.files` and `client.skills`, with `Beta`-prefixed type names under `anthropic.types.beta`. One exception applied: raw HTTP requests that still sent those headers kept receiving the beta shapes.

```python
from anthropic.types.beta import BetaFileMetadata, BetaSkill
```